**What counts as a programmatic check**

"Programmatic check" covers eval graders such as exact match, contains-substring, JSON validation against a schema, a classification label from a fixed set, code that compiles, and a test that passes. For a Claude app, these graders are deterministic and free. They fit when the output is a number, a closed-set label, structured data or a pass/fail result, since the check then measures the answer and not its phrasing. On free-form prose that can be validly worded many ways they become brittle, and a model judge belongs there instead.